**Briefing: speed, resources and user experience of a slash command**

Beyond correctness, the plugin-dev plugin's command-development skill (GitHub repository anthropics/claude-plugins-official) recommends in its testing guide that authors of Claude Code slash commands check performance and user experience.

**Response time.** The script `test-command-performance.sh` takes a command name and loops over five runs, recording each start time with `date +%s%N`. It is only partly automated, because the tester invokes the command and records the end time manually. The analysis covers average response time and variance, and the acceptable threshold is under 3 seconds for fast commands.

**Resource usage.** The tester starts `claude --debug` in one terminal and `watch -n 1 'ps aux | grep claude'` in a second, then executes the command while observing memory usage, CPU usage and process count.

**Usability.** An eight-item checklist asks whether the command name is intuitive, the description is clear in `/help`, the arguments are well-documented and the error messages are helpful. It also asks whether output is formatted readably, long-running commands show progress, results are actionable and edge cases have good UX (user experience).

**User acceptance.** The guide advises recruiting beta testers and supplies a template to hand them, written for a placeholder command, `/my-new-command`. It has three scenarios, each scored 1-5:

1. Basic usage, `/my-new-command`, rated for clarity.
2. Use with arguments, `/my-new-command arg1 arg2`, rated for usefulness.
3. An error case, `/my-new-command invalid-input`, where a helpful error message is expected and that message is rated.

Four feedback questions follow: whether the command was easy to understand, whether the output met expectations, what the tester would change, and whether the tester would use the command regularly.